**Context7 plugin in Claude Code: no Node install needed, right?**

Correct. The Context7 plugin, a third-party Claude Code plugin maintained by Upstash, requires no local Node.js, npm or npx. It connects Claude Code to a remote MCP server that Context7 hosts, so the server doesn't run on your machine. The server's address is:

```
https://mcp.context7.com/mcp
```

Through that connection Claude Code gets the plugin's two tools: `resolve-library-id`, which searches for libraries, and `query-docs`, which fetches a library's documentation.